Blocking direct connections is the safeguard for organizations that cannot accept unproxied traffic from Claude Desktop on 3P while using a proxy auto-config (PAC) file. Two failures cause such traffic. A failed fetch of the file sends the app direct. On macOS and Windows, where Claude's VM gets its own copy every time it starts, a failed copy leaves the VM direct until the following start. Both cases arise when the PAC file is configured through `egressProxyPacUrl`.